**Q: So the last box in the `k12-check-for-understanding` teacher guide is about patterns across a group's answers rather than one student's choice, correct?**

Correct. The "What to look for across responses" box closes the teacher guide in Anthropic's `k12-check-for-understanding` skill. It is 2–3 sentences long, grounded in the coherence map, and written in asset-based language.

The box addresses the difference between two situations. In one, a shared pattern points to a single prior-grade gap, and those students can all be routed to it together. In the other, responses show scattered on-grade confusions, each of which needs different handling. The template marks the box up as `<div class="look-for">`, after the final item.